A user can narrow a code review in Anthropic's Engineering plugin by stating a concern such as "Focus on security". Adding context, for example "This handles PII" or "This is a hot path", helps direct attention, and submitting tests with the change brings test coverage and quality into the review. These three pieces of advice are the tips listed in the code-review skill of the anthropics/knowledge-work-plugins repository.